**"Claude can't sign you in" on a plugin's connector**

At a university lab, researchers try to connect a plugin's sample-database connector and are stopped with "Claude can't sign you in to `<server-name>` through this plugin." Priyanka, the lab's systems administrator for Claude Desktop on 3P (third-party), needs to know where to look.

The connector is a remote MCP server declared in the plugin's `.mcp.json` file. For this message she checks:

* that `disableDeepLinkRegistration` isn't `true` (it should be unset or `false`)
* that `claude://` links open Claude Desktop on the researchers' devices
* that the server's entry is valid, which she can test with `claude plugin validate <plugin-folder>` and in Claude Desktop itself
* that the entry has no `oauth.clientId`

If the server can't meet these sign-in requirements, she can replace it with a `managedMcpServers` entry. The similar message that says "couldn't" points to the authorization server instead.